**Users and Groups Compared in the Claude Code Telegram Plugin**

The Telegram plugin for Claude Code grants access to individual users and to groups, and it identifies both by number.

| | Users | Groups |
| --- | --- | --- |
| Identifier | Numeric user ID, e.g. `412587349` | Supergroup ID, e.g. `-1001654782309` |
| Add | `/telegram:access allow 412587349` | `/telegram:access group add -1001654782309` |
| Remove | `/telegram:access remove 412587349` | `/telegram:access group rm -1001654782309` |
| Lookup bot | @userinfobot | @RawDataBot |

A user ID is permanent, whereas a username is optional and mutable, and the allowlist stores the IDs. Pairing, the code-based approval flow for unknown senders, records the ID automatically. For a manual lookup, the person messages @userinfobot and receives their ID in reply; forwarding one of their messages to @userinfobot works as well.

A supergroup ID is negative, carries a `-100` prefix and is not shown in Telegram's interface. Adding @RawDataBot to the group for a short time produces a JSON blob that includes the chat ID. Alternatively, add your own bot and run `/telegram:access`, which shows recent dropped-from groups.

Groups carry extra options. Each is off until opted in, and by default (`requireMention: true`) the bot responds only when @mentioned or replied to. The `--no-mention` flag processes every message but also requires disabling Telegram's privacy mode, and `--allow id1,id2` limits triggering to the listed members.

Both kinds of access appear in the output of a bare `/telegram:access`, which prints the policy, allowlist, pending pairings and enabled groups. Its `set <key> <value>` form changes `ackReaction`, `replyToMode`, `textChunkLimit`, `chunkMode` and `mentionPatterns`.